**Q: I keep going back and forth on whether my project should run agents in a fixed order. What kinds of jobs is that meant for?**

A: Anthropic's "Building Effective AI Agents" guide lists four scenarios suited to sequential orchestration: multi-stage processes with clear linear dependencies and predictable progression, data transformation pipelines where each stage adds value that the next depends on, stages that can't be parallelized, and progressive refinement such as draft-review-polish. It also gives two examples. One is generating marketing copy and then translating it into different languages. The other is writing a document outline, validating that the outline meets specific criteria, and then writing the full document from the approved outline.